**How to isolate authentication tests, following Anthropic's sample suite**

The test-driven development example in Anthropic's guide "Scaling agentic coding across your organization" shows Claude Code answering a request for tests with a Python pytest file, `tests/test_auth_system.py`. The file groups its tests under registration, login, JWT token and password reset. Its techniques can be followed in five steps.

1. Build the object under test in a fixture (a setup function that pytest passes to tests), with a `Mock()` standing in for the database:

```python
@pytest.fixture
def auth_system(self):
    return AuthSystem(secret_key="test_secret", db_connection=Mock())
```

2. Fix the answers of database calls and internal methods with `patch.object(..., return_value=...)`.

3. Check errors with `pytest.raises`. The sample expects `AuthenticationError` for a failed login:

```python
with patch.object(auth_system.db, 'get_user_by_email', return_value=None):
    with pytest.raises(AuthenticationError) as exc_info:
        auth_system.login("nonexistent@example.com", "any_password")
    assert "Invalid credentials" in str(exc_info.value)
```

The wrong-password test asserts the identical "Invalid credentials" text. A malformed email or a weak password at registration uses a different exception, `ValidationError`.

4. Confirm side effects on a patched method. The password reset request test patches `_send_reset_email` as `mock_send` and then calls `mock_send.assert_called_once()`.

5. Inspect tokens by decoding them. For an access token the sample decodes and checks three claims:

```python
decoded = jwt.decode(token, "test_secret", algorithms=["HS256"])
assert decoded['user_id'] == user_id
assert decoded['type'] == 'access'
assert 'exp' in decoded
```

To test expiry, encode a token yourself with `exp` set an hour in the past, pass it to `verify_token`, and assert that the result's `valid` field is `False`.